**Q: Do the Trajectory Labs results tell me how safe the Claude or OpenAI Chrome extensions are against prompt injection?**

They don't. In that evaluation, commissioned by Anthropic, both Codex and Claude Code used an identical browser integration produced by Trajectory Labs, PBC. It provides a set of MCP tools that form a thin wrapper around common Chrome APIs such as `navigate`. Safeguards built into first-party browser integrations, such as the Chrome extensions provided by OpenAI and Anthropic, were not tested. For that reason Anthropic says the results should be viewed as a measurement of the underlying model rather than of the complete set of safeguards that might exist in a given deployment.